Platform engineer Niklas added his team's translation-sync bot to the repository's allowed bots, yet Claude still ignores the bot's pull requests on github.com. In this repository, people have always had to ask for Claude's help by comment.

That habit points to the cause. PR Steward, a Claude Code feature, may have the bot listed in the `steward:` block of `.claude/skills/steward/SKILL.md`, but it doesn't start on the bot's pull request while the repository's **Steward** setting is **Manual**. Niklas asks an Owner of the Claude organization to set it to **On**. Then someone with write access comments on the bot's pull request:

```
@claude steward
```

He should tell the team about a side effect first: setting the repository to **On** also starts PR Steward on people's eligible pull requests, not only on the bot's.